**Q: My MCP server wrote the `requestState` value itself, so surely I can just decode it and trust it when it comes back?**

You can't. `requestState` is the opaque string a server includes in an incomplete response and receives again when the client retries, which means it passes through the client. MCP proposal SEP-2322 (Multi Round-Trip Requests, created 2026-02-03) treats the client as an untrusted intermediary and says a server MUST always validate the state in any request that contains it. If your state is plaintext, the decoded values MUST be handled as untrusted input and checked the same way you check any other client-supplied data. SEP-2322 is Final and historical, and the current MCP specification is where the authoritative requirements live.